# Worked example: re-planning a screenshot agent for Claude Haiku 5.5

A team runs an agent on Claude Haiku 4.5 that operates a desktop application with computer use. It sends 2,000 by 1,500 pixel screenshots and an instruction prompt that measures 10,000 tokens. Here is how the move to Claude Haiku 5.5 on the Claude API works out.

**Text.** Claude Haiku 5.5 has the tokenizer used by Claude 4.7 and later models, which yields approximately 30 percent more tokens than Claude Haiku 4.5 for the same text. The prompt lands near 13,000 tokens, though the real figure depends on content and has to be counted. The tokenizer does not alter the shape of requests, responses, or streaming events.

**Screenshots.** Claude Haiku 4.5's standard image tier downscales anything past 1,568 pixels on the long edge or 1,568 visual tokens, so these screenshots were being shrunk. The high-resolution tier on Claude Haiku 5.5 sets those thresholds at 2,576 pixels and 4,784 visual tokens. At this size, each screenshot costs about 2.5 times the visual tokens it did before.

**Tool declaration.** The agent declared `computer_20250124` under the `computer-use-2025-01-24` beta header. Claude Haiku 5.5 returns a 400 error for that tool, so the team removes the header and declares the `computer_toolset_20260801` toolset. Their environment cannot zoom, and zoom is on unless disabled, so the `tools` entry becomes:

```json
{
  "type": "computer_toolset_20260801",
  "configs": { "zoom": { "enabled": false } }
}
```

They also apply the request and agent-loop changes that Anthropic lists for migrating from `computer_20251124`.

**Web steps.** Part of the workflow fills in forms on webpages. Claude Haiku 5.5 supports the browser use tool, `browser_toolset_20260801`, for tasks inside webpages, an option the team lacked on Claude Haiku 4.5.